**Recurring usage in an idle Claude Code session**

Plan usage can keep rising in a long Claude Code session even though you have typed nothing for a while. One cause is work that is set to run at a regular interval, since every run has Claude read the session's entire context again. If this pattern matches what you see, check whether the session has a session-scoped scheduled task, which continues to fire during idle time.